# Lab exercise: label a Claude request in Go and read the HTTP reply

**Goal.** Use the Anthropic Go SDK to give a client a default header, change that header for one call, and print the HTTP status and headers that come back.

**Background.** Configuration in this SDK follows the functional options pattern. Each function in the `option` package returns a `RequestOption`, which is a closure that mutates a `RequestConfig`. The same option works in two places: on `anthropic.NewClient()` or on a single call.

**Step 1.** Build the client. The header given here travels with every request that the client makes.

```go
client := anthropic.NewClient(
	option.WithHeader("X-Some-Header", "nightly-job"),
)
```

**Step 2.** Send a message with two per-request options.

```go
var response *http.Response
message, err := client.Messages.New(
	context.TODO(),
	anthropic.MessageNewParams{
		MaxTokens: 1024,
		Messages: []anthropic.MessageParam{
			anthropic.NewUserMessage(anthropic.NewTextBlock("Name three sorting algorithms.")),
		},
		Model: anthropic.ModelClaudeOpus5_6,
	},
	option.WithHeader("X-Some-Header", "manual-run"),
	option.WithResponseInto(&response),
)
if err != nil {
	panic(err.Error())
}
fmt.Printf("%+v\n", message.Content)
fmt.Printf("Status Code: %d\n", response.StatusCode)
fmt.Printf("Headers: %+#v\n", response.Header)
```

**What to notice.**

- This request carries `X-Some-Header: manual-run`. The name matches the client's header, so the value on the call overrides `nightly-job` for this request.
- `option.WithResponseInto` takes the address of a `*http.Response` variable. It gives access to the raw HTTP data, and the parsed `message` is returned as usual, so the code prints both.

**Extension.** If the results are not what you expected, add `option.WithDebugLog(nil)` to the list of options. It is a request option like the others and can help while you debug.